**Seven hooks for state in a Zoom video call**

Seven custom hooks manage session and media state for a React app on the Zoom Video SDK. The session lifecycle belongs to `useSession`, the participant list to `useSessionUsers`, and the local user to `useMyself`. Video capture is controlled by `useVideoState` and audio by `useAudioState`. Screen sharing has two hooks: `useScreenshare` manages sharing, and `useScreenShareUsers` reports who is currently sharing. All seven live in the `src/hooks/` directory of the `@zoom/videosdk-react` package.